`code_execution_20260120` is a code execution tool that the Anthropic Go SDK began supporting in version 1.51.0, released on 2026-06-18. The web fetch tool with the 20260318 date label was added eleven days later, in version 1.53.0 of `anthropic-sdk-go` on 2026-06-29.